`null` and `""` both clear a Claude Tag Bundle's instructions when they arrive in the `instructions` field of Update Bundle. They differ in reliability. Some clients leave a `null` field out of the request, and Update Bundle changes nothing for a field that is left out. The empty string avoids that problem, so it's the value to send. This applies to the Claude Tag API, which is in beta for Claude Enterprise organizations only.

```json
{"instructions": ""}
```